**Q: A teammate told me MCP elicitation works in any Claude Code 2.1 release. Is that so?**

Not according to Anthropic's mcp-server-dev plugin, a set of skills for designing and building MCP servers that work with Claude. Its list of version pins, `versions.md`, gives the requirement as "Claude Code ≥2.1.76 for elicitation". That means version 2.1.76 or later, so earlier 2.1 releases fall below the stated minimum.

The plugin makes the claim in `elicitation.md` at line 15 and in `build-mcp-server/SKILL.md` at lines 43 and 76. It treats the number as version-sensitive and last verified it in 2026-03.